**Which config keys push design systems through MDM?**

*No admin console for us. We configure Claude Desktop on 3P with MDM, and one team uses a bootstrap server.*

The same two keys serve both. `allowedPluginMarketplaces` describes the marketplace, and `artifactsDesignSystemPlugins` lists which of its plugins are design systems:

```json
{
  "allowedPluginMarketplaces": [
    {
      "source": "github",
      "repo": "acme/brands",
      "ref": "3f9c1a7be04d52816f0c9d3e8a7b64125de0f983",
      "credentialKind": "userGit"
    }
  ],
  "artifactsDesignSystemPlugins": [
    "acme-design-system@acme-brands"
  ]
}
```

Use a full 40-character commit for `ref`, never a branch or tag. Entries in the second list take the form `plugin@marketplace`, with the organization's default first. One difference applies to an MDM profile: there, each of these lists has to be written as a string.